**Q: My boss wants a write-up on how we stack up against rival products. Is there something for that in Anthropic's Product Management plugin?**

Use `/competitive-brief`. This command in Anthropic's Product Management plugin researches competitors and creates a brief with feature comparisons, positioning analysis, and strategic implications. In the plugin's example workflow, it begins by asking which competitors or feature area to analyze, and the user requests a comparison of their onboarding flow with two competitors.

The plugin also includes a skill named `competitive-analysis`. It covers feature comparison matrices, positioning analysis, and win/loss analysis.